**How devices enroll in Trusted Devices**

Trusted Devices gives each device used for Claude Code Remote Control its own enrolled credential. On first use of a device, the member might be prompted to sign in again through the organization's normal flow, including SSO if it is configured, and that sign-in enrolls the device. Enrollment can also happen without asking. Claude Desktop and the mobile apps can enroll when the member signs in, and a browser can enroll when the member opens a Remote Control session within minutes of signing in.